**Recovering Zoom recordings**

Recovering a meeting's recordings in Zoom is done with `PUT /meetings/{meetingUUID}/recordings/status`; note that its path parameter is the meeting UUID, not `meetingId`. When only one recording needs recovering, the call is `PUT /meetings/{meetingId}/recordings/{recordingId}/status`. The Zoom Meetings API inventory in the partner-built Zoom plugin, found in Anthropic's anthropics/knowledge-work-plugins repository, files both under Cloud Recording and names them `recordingStatusUpdate` and `recordingStatusUpdateOne` respectively.